**I'm writing an onboarding runbook for MCP tunnels. Could someone list, in order, what the init step takes care of?**

For MCP tunnels on Claude Platform (research preview), one run of `setup init` covers these steps:

1. It attaches to a tunnel. If no tunnel ID is supplied, it creates a tunnel, unless an ID is already stored in the output from an earlier run.
2. It generates a certificate authority (CA) and a server certificate.
3. It registers the CA.
4. It retrieves the tunnel token.
5. It writes all of these outputs to the destination named by `--output`, either `dir:/path` or `k8s-secret:NAME`.

Your runbook should also note that the command authenticates through Workload Identity Federation and that `--api-url`, or the `API_URL` variable, is required.